Retrieval Augmented Generation (RAG), a technique for using Claude with large documents, has three key components. The first is document preprocessing and chunking, which splits text into smaller pieces. The second is a search mechanism that finds the relevant chunks. The third is intelligent selection of which chunks to include in prompts to Claude.